**Glossary: configuration keys in the Field monitor quickstart for Claude Managed Agents**

Field monitor is a Claude Managed Agents template that scans software blogs and writes a weekly brief to Notion. The entries below cover the files and keys that determine what the agent is built from and what it can reach.

**`agent.md`.** The file that defines the agent, with YAML frontmatter on top and the prompt beneath it.

**`deployment-weekly-field-digest.yaml`.** The second file of the quickstart. It settles when and how the agent is run, and the deployment it describes is named `Weekly field digest`.

**`agent` and `environment_id`.** Two deployment keys whose values are relative file paths. Despite the `_id` suffix on the second one, neither holds an ID here:

```yaml
agent: "./agent.md"
environment_id: "./environment.yaml"
vault_ids: []
```

**`vault_ids`.** The deployment's list of vaults. As shipped it has no entries, although the agent declares a Notion server.

**`mcp_servers`.** The frontmatter list in `agent.md` where MCP servers are declared. Field monitor has one, called `notion`, of `type: url`.

**`mcp_toolset`.** A tool type that refers back to a declared server through `mcp_server_name`. Notion access uses both halves, the server entry and this tool entry, joined by the name `notion`.

**`agent_toolset_20260401`.** The type string for the agent toolset. Field monitor lists it under `tools` on a single line and adds no other settings to it.

The last three entries appear together in the frontmatter:

```yaml
mcp_servers:
  - name: notion
    type: url
    url: https://mcp.notion.com/mcp
tools:
  - type: agent_toolset_20260401
  - type: mcp_toolset
    mcp_server_name: notion
```